**Q: I develop on Linux, where nearly any file name is legal. Are there names that the Claude plugin directory rejects?**

Yes. File and folder names in a submission must be valid on both Windows and macOS. That rules out:

- a colon in the name
- a trailing dot or trailing space
- a Windows device name, such as `con.md` or `prn`
- two names that differ only by capitalization, such as `Setup.md` and `setup.md`

A violation stops validation in the developer portal before any report exists. The submission form shows the single error **Couldn’t validate that repository** and no findings. The plugin-path and `.gitattributes` checks produce that same error without naming the cause, so if your file names are clean, look at those two next.